"What principal actually arrives?" is a better question than "what did I configure?" when a correctly permissioned call is still refused with a 403. With a proxy or impersonation hop between caller and receiver, the identity presented is usually that of the final hop and not of the system that started the call. The receiver's auth log reveals the real principal, which should then be granted access limited to the single path required. Anthropic's On-Call Kit records this pattern in its deploy-rollout triage reference, citing the fictional incident INC-142.